Marcus, a data analyst helping pilot a new tool at a federal lab, has finished logging in through his browser. His administrator asks him to prove that the session runs through the agency's connection and carries the organization's configuration.

The `/status` command inside Claude Code gives that proof. After a gateway sign-in to Claude for Government, where the Claude Code command-line tool is in early access, Marcus types `/status` at the Claude Code prompt and reads three fields:

- **API provider** reads **Cloud gateway**.
- **Gateway URL** shows the agency's gateway address, the one that the administrator set in `forceLoginGatewayUrl` in the device's managed settings.
- **Setting sources** lists **Enterprise managed settings (remote)**.

This check belongs after sign-in and inside a Claude Code session, unlike `claude doctor`, which is run in a terminal before signing in.